The artifact list in a Claude organization data export covers users' private artifacts as well, yet appearing on the list does not grant access. The links give the Team or Enterprise Primary Owner who ran the export no access to those private artifacts. As a result, the Primary Owner may be unable to open private artifacts that belong to current users or to former users.